**Validate External Key**

Validate External Key is an operation in the External Keys group of the Claude API's beta organization endpoints. It validates an external key config against the customer's KMS (key management service). The check is an encrypt/decrypt roundtrip, and the config to check is named by `external_key_id` in the path:

```
POST /v1/organizations/external_keys/{external_key_id}/validate
```

The result of the roundtrip comes back as an `ExternalKeyValidateResponse` object.